**Omitting the `thinking` field on Claude Opus 5.6**

The `thinking` field is optional in a Messages API request to Claude Opus 5.6, and leaving it out still gives adaptive thinking. This makes deletion a valid way to port a Claude Sonnet 5.5 request that set `"thinking": { "type": "between_tools" }` to turn off up-front thinking:

```json
{
  "model": "claude-opus-5-6",
  "max_tokens": 16000,
  "output_config": { "effort": "low" },
  "messages": [{ "role": "user", "content": "..." }]
}
```

The `low` effort level reduces how much Claude Opus 5.6 thinks. It doesn't switch thinking off.